**A file named for a vault isn't picked up**

Because `vault.yml` is a name that other tools use for secrets files, a `vault` prefix is not accepted as evidence that a file describes a Claude API vault. If `vault_staging.yaml` goes unrecognized when `ant apply` walks your project, there are two fixes: move the file into the `vaults/` directory, or add the top-level field `type: vault`. Applying vault files requires version 1.34.0 or later of the `ant` CLI.